**When an outcome's evaluation begins**

An outcome's evaluation in Claude Managed Agents is held back in a session created with `async_tools={"type": "enabled"}`. It waits for one of two conditions: no script is open, or a stop ends the turn. Scripts are what the agent starts to make tool calls while it goes on working, and a single open one is enough to keep the evaluation waiting unless such a stop occurs.